# Worked example: from revenue tables to Projection Assumptions

Suppose Claude is running Task 5 (Report Assembly) of the initiating-coverage skill, from the equity-research plugin in Anthropic's `anthropics/financial-services` repository, for a hypothetical company with four products and three regions.

**Gather the breakdowns.** Both come from the model's `Revenue Model` tab. Table 3, Revenue by Product, runs 20-30 rows and typically begins near row 5. Table 4, Revenue by Geography, runs 15-20 rows and typically begins near row 40. Each row carries a product or region name, historical years, projected years, % of Total and YoY (year-over-year) Growth.

**Size the assumptions.** Projection Assumptions must go product-by-product at 8-12 points per product, so four products call for 32-48 points. It must also go region-by-region at 6-8 points per region, so three regions call for 18-24. Margin, opex (operating expenses), capex (capital expenditure) and working capital assumptions are required as well. The skill marks this part as critical, stating that it "separates amateur from professional analysis".

**Place it in order.** At 2,000-3,000 words, Projection Assumptions is the longest of the five quantitative sections in Step 3 and is written second. Financial Analysis (1,200-1,800 words) precedes it. Scenario Analysis (1,500-2,000 words), Growth Drivers (800-1,200 words) and Valuation Methodology (800-1,200 words) follow in that order.

**Finish the step.** In Growth Drivers, Claude picks 3-5 key drivers, quantifies each opportunity, gives a timeline and milestones, and cites evidence from the model. Valuation Methodology then covers the discounted cash flow (DCF) analysis and its assumptions, the comparables rationale, precedent transactions if applicable, reconciliation and weighting, and how the price target is derived.